**Q: The switch to the new Claude Enterprise seat is supposed to keep accounts and sessions as they are, so nobody needs to sign in again, correct?**

Not quite. User accounts and sessions do stay the same when Anthropic converts Standard and Premium seats to Claude Enterprise seats, but everyone should still log out and log back in after the migration is complete. Doing so refreshes the experience and ensures that legacy settings are not cached.

"Everyone" covers all employees in the organization: the Primary Owner, Owners and Users. Timing matters, since the step belongs after the migration has finished, and people may be unable to reach Claude while it is under way. Admins don't need to re-send invites, because the seats convert in place.